**Q: My calendar connector worked fine in Claude for weeks, and now its row says Reconnect. What happened, and do I need to add it from the directory again?**

A connector's row shows **Reconnect** when Claude has lost access to the connected service. You don't have to go back to the Connectors directory and add it again. Select **Reconnect** on that row and sign in to the service again to restore Claude's access. The connectors you've added are listed at claude.ai/customize/connectors/yours.